**I call `client.messages` and turn response blocks into dicts myself. What's the safe way to do that for a compaction summary?**

Avoid a plain `model_dump()`. In the Anthropic Python SDK, it adds `citations: null` and `text: null` to the `compaction` block, the signed summary returned by on-demand compaction (Claude API beta, header `compact-2026-09-04`), and the API rejects the block in that form. Either of these works, where `block` is the compaction block:

```python
data = block.to_dict()
data = block.model_dump(exclude_none=True)
```

The alternative is switching to `client.beta.messages` and resending the content directly. With `summary` as the compaction response, that's `history = [{"role": "assistant", "content": summary.content}]`.